The CCU price is fixed at $0.01 USD, so one hundred Claude Consumption Units (CCUs) represent $1.00 USD of fees owed. Those fees are calculated at the applicable prices in the API section of the Claude pricing page (claude.com/pricing#api), after any discounts have been applied. On a marketplace platform such as Claude Platform on AWS or Claude in Microsoft Foundry, 12,500 CCUs therefore stand for $125.00 in fees.